An unanswered query gets exactly one more try in its round, and then the FLOOR stop rule, based on the minimum count of answered or partial queries, is applied. The workers for a round all start together in one message, one per query file. Which sub-agent type does the work depends on the round number: `math-proof-worker-deep` from the escalation round ESC_ROUND onward and `math-proof-worker` before it. Together these rules describe step (c), the wave, in the round loop of `/math-proof:siege` in the math-proof plugin for Claude Code.